**Am I right that transferring ownership of Zoom Clips is listed only with admin-level scopes?**

Yes. In the Zoom plugin's granular OAuth scopes reference, kept in Anthropic's knowledge-work-plugins repository, both Zoom Clips transfer endpoints appear with a single scope ending in `:admin`. Transferring the owner of clips uses `clips:write:transfer_owner:admin`, and checking the status of a transfer task uses `clips:read:transfer_task_status:admin`. Neither endpoint is shown with an unsuffixed scope or a `:master` scope. This differs from endpoints such as getting a clip, which the reference lists as both `clips:read:clip` and `clips:read:clip:admin`.